The FDA clinical protocol template in the clinical-trial-protocol skill, part of Anthropic's anthropics/healthcare repository, maps two of its terms to ClinicalTrials.gov vocabulary at the start of Section 3, Objectives and Endpoints. For purposes of registration and reporting to ClinicalTrials.gov, the template's "Objectives" align with the registry's "Primary Purpose", and its "Endpoints" align with the registry's "Outcome Measures".